The UI State and Components Specification for the email-agent demo in anthropics/claude-agent-sdk-demos lists six design goals. Separation of concerns means actions and listeners manipulate data while components handle presentation. Persistence means UI state, the agent's structured application data, survives across sessions. Reusability lets several components render one state differently. Real-time means updates reach all connected clients immediately. Type safety is full TypeScript support with generics and schemas. Extensibility means users can easily create custom state types and components.